**Pairing each kind of agent tool call with its closing event**

Custom, built-in and MCP tools each open and close with their own event types in a Claude Managed Agents session. A custom call arrives as `agent.custom_tool_use` and ends with `user.custom_tool_result`, matched on `custom_tool_use_id`. For a built-in tool the pair is `agent.tool_use` and `agent.tool_result`, linked by `tool_use_id`. MCP calls use `agent.mcp_tool_use` and `agent.mcp_tool_result`, linked by `mcp_tool_use_id`. A Python client following the reference loop (Python 3.11+, `anthropic` 2.19.0+, beta sessions namespace) stores all three opening events under their event ID.

```python
case "agent.custom_tool_use" | "agent.tool_use" | "agent.mcp_tool_use":
    calls[event.id] = event
```